One requested change should leave a teacher plan and three tier sheets in sync. The method is to alter the common baseline first and to edit content used by several documents a single time, so that each document pulling it picks up the same change. In Anthropic's `k12-lesson-differentiation` skill that baseline is `differentiation.json`, the common content lives in `shared`, and Claude re-reads `references/output.md` before starting the targeted edits.